**Q: Which Compliance API event tells me that Claude Code cloud sessions were switched on or off for our organization? I can't find anything called "cloud sessions".**

The identifier says "web" instead of "cloud": it is `claude_code_web_enabled`. In the feed from `GET /v1/compliance/activities`, a change to the organization's Claude Code cloud sessions setting is recorded as an entry with that `type` in the `updates` array of a `claude_organization_settings_updated` activity. Its `current_value` and `previous_value` give the state after and before the change, and each is an optional boolean that may be null.

Enabling the setting could produce:

```json
{"type": "claude_code_web_enabled", "current_value": true, "previous_value": false}
```